**Before I dig into Anthropic's Terraform provider, is there some overall structure to its resources, or is it one flat pile?**

There is a structure. The official provider, `anthropics/anthropic` (currently in beta), sorts its resource types into three kinds:

- **Managed Agents**, such as `anthropic_beta_agent` and `anthropic_beta_environment`.
- **Managed Agents on Amazon Bedrock**, such as `anthropic_beta_bedrock_agent`.
- **Organization**, such as `anthropic_workspace` and `anthropic_service_account`.

The kind tells you what setup a resource needs. On the Claude API, Managed Agents resources need a credential that acts in one workspace, while organization resources need an organization-level credential. The Bedrock types go with `platform = "bedrock"` in the provider block. For the remaining resource types and all the data sources, check the provider's pages on the Terraform Registry.